`role:write:admin` and `role:master` are two classic Zoom OAuth scopes with identical API lists. Each is associated with eight APIs: Create a role, Update role information, Delete a role, Assign a role, Unassign a role, List roles, List members in a role and Get role information. They differ in reach, since `role:master` applies to sub account user roles and `role:write:admin` applies to all user roles, according to the Zoom plugin's scopes reference in anthropics/knowledge-work-plugins.